**Pause and unpause in self-hosted Claude Managed Agents**

Pausing, added to self-hosted Claude Managed Agents on December 9, 2026, acted on an agent as a whole. A single request did two things: it interrupted the sessions that the agent had running, and it caused new work to be refused. The refusal lasted until you unpaused the agent. A pause was not a guarantee of total stillness, since some work can continue while the agent is paused.